Lars maintains a web service and follows two busy Slack channels plus one GitHub repository. He wants his morning summary drawn from those places, and he needs to know how to list them.

The Sources section of `preferences.example.md`, the template in the daily-brief quickstart (`anthropics/claude-quickstarts`, a scheduled Claude Managed Agents agent), holds both lists:

```
Slack channels to read (the bot must be a member of each):

- `C0123456789` (#example-support)
- `C0234567891` (#example-escalations)

GitHub repositories to read (open pull requests where the reader is a requested reviewer or the author):

- `example-org/example-repo`
```

Channels are listed by channel ID, and the Slack bot must be a member of each one, so Lars adds it to both channels. In each repository, the agent looks at open pull requests where Lars is a requested reviewer or the author. The values shown are placeholders for his own.